# Side by side: a local edit under `read_only` and under `read_write`

In a self-hosted sandbox for Claude Managed Agents (beta), your worker process downloads each attached memory store to a directory and keeps it in sync. The `access` value given at attachment determines the fate of a local change.

| Question | `access: "read_only"` | `access: "read_write"` |
| --- | --- | --- |
| Do `write` and `edit` work in the directory? | No, they refuse | Yes, on the local copy |
| Does the worker upload from it? | Never | Yes, changed files |
| The file is altered and the store gets a new version of that memory | Next sync overwrites the file | Next sync overwrites the file |

**Under `read_only`.** Choose this mode when the session should read the store without changing it. A file can still be altered locally by `bash`, or by a custom tool or MCP server served from the sandbox. Only two events clear that alteration: a newer store version of the memory arriving through the next sync, or the directory's removal when the worker finishes with the session.

**Under `read_write`.** A memory changed on both sides since the previous sync is a conflict, which the worker settles at the next sync:

- Store changed, sandbox changed: the file takes the store's version.
- Store changed, sandbox deleted: the file reappears with the store's version.
- Store deleted, sandbox changed: the file becomes the memory again.

The last table row looks identical in both columns, but the cost differs. Under `read_only` the alteration was never bound for the store. Under `read_write` the agent's tool call succeeded, and the overwrite still discards its work.